For six weeks a skincare brand has run the same Instagram videos. Its performance marketer notices frequency climbing, meaning the same people see the ads more often, while results slide. The designer is waiting to hear what to make next.

PaidSync, a Claude marketplace plugin that connects Claude to a user's own ad accounts, has a skill for this named `creative-fatigue-scan`. It is for questions about which Meta ads are tired, about creative fatigue, about why Meta results slide as frequency climbs, or about what creative to brief next. The skill reads Meta's own fatigue flag and rankings first, so its starting point is Meta's own signals. With the brand's Meta account connected, the marketer can ask Claude which ads are tired and what to brief the designer on.